**I set a country in `external_user_details` on a Claude API user profile. Can I send `null` to wipe it?**

No. On the Update User Profile endpoint (`POST /v1/user_profiles/{user_profile_id}`), a value in `external_user_details` cannot be cleared once it is set, and `null` is rejected. You can overwrite it, though: each field you send replaces the stored value, and each field you omit stays unchanged.

`external_user_details` holds details about the entity the profile represents, as your platform states them. This body changes only the account status:

```json
{"external_user_details": {"account_status": "suspended"}}
```

The parameter isn't accepted under the legacy `user-profiles-2026-03-24` and `user-profiles-2026-08-18` beta headers.